**Claude writes a lot of code for me, and I'm nervous about simply executing it. Does Vercel offer anything for that?**

The piece to look at is Vercel Sandbox. It is one of the Vercel primitives that Vercel's Claude Marketplace listing says you can plug in to Claude, where it appears alongside Vercel AI Gateway. According to the listing, Vercel Sandbox lets you run Claude-generated code quickly and securely. Vercel's wording speaks to the worry you describe: it says Sandbox "gives you the confidence to run Claude-generated code quickly and securely." Both the speed and the security are Vercel's claims in that listing.